`aws_region=` or `AWS_REGION`, set to the region that the application really uses, is the fix for a Bedrock client that has no region on the `anthropic` Python SDK 1.x. The value is never invented. If the correct region cannot be determined, the `AnthropicBedrock()` or `AsyncAnthropicBedrock()` call is flagged as needing one. `"us-east-1"` is hardcoded only on confirmation that the application was actually using the old implicit default.

```python
client = AnthropicBedrock(aws_region=actual_region)
```